Microsoft Foundry does not offer the `/v1/user_profiles` endpoints, so it cannot be the place where you create user profiles, the records whose IDs attribute requests to end customers. For a Claude in Microsoft Foundry deployment hosted on Anthropic, create them in an organization on the Claude API. Deployments hosted on Azure follow a different path: contact your Anthropic account team before sending any user profile IDs.